**A download that Chat's file analysis depends on**

Before Claude can run code against attachments in Chat, Claude Desktop on third-party (3P) needs a component that it normally fetches from Anthropic. Administrators who deployed the offline installer are the exception, and their devices skip that download. The component is the sandbox VM bundle, which advanced file analysis can't run without.